On his first day using Claude with the Common Room plugin, a newly hired account executive wonders whether he has to state his employer and job title before asking for help with a call.

The plugin's my-company-context.md reference, in Anthropic's knowledge-work-plugins repository, starts from a record instead. Its first step for gathering company context is to fetch Common Room's `Me` object, which includes the user's company name and title. Company context here means what the user's company sells, its ideal customer profile (ICP) and its competitive positioning. After `Me`, the list continues with a Common Room lookup of that company, web search and the current conversation. A direct question to the user is the fifth and last step, used only if the others leave the context unavailable.